**Who owns what: the prompt writer and the application developer**

Five practices are recommended for Claude's text editor tool, the Anthropic-defined tool named `str_replace_based_edit_tool` that lets a model such as `claude-opus-5-6` view and modify text files through the Messages API. Two of them are carried out in the wording of the request, and three around the edit itself.

**In the prompt**

1. *Give clear context.* Say which files to examine or which issues to address, because this helps Claude pick the right files and make appropriate changes. "Can you fix my code?" offers little. "There's a syntax error in my primes.py file that prevents it from running. Can you fix it?" supplies both the file and the fault.
2. *Be explicit about file paths.* This counts most when several files are in play or when they live in different directories. "Review my helper file" leaves the location open, whereas "Can you check my utils/helpers.py file for any performance issues?" settles it.

**Around the edit**

3. *Create backups before editing.* The backup system is part of the developer's application. It copies a file before Claude is allowed to change it, above all when the code is important or in production, and it keeps the copies outside the directories that Claude can edit.
4. *Handle unique text replacement carefully.* This applies to the `str_replace` command, which exchanges one piece of text for another.
5. *Verify changes.* The check takes place after Claude has made its edits.

A team can divide the list accordingly: whoever writes the request templates reviews items 1 and 2, and whoever maintains the tool handler reviews items 3 to 5.